**Two callers, two credentials**

Once tools run on your own machines, two programs authenticate with Claude Managed Agents (beta): your application and the worker that executes the agent's tool calls in the self-hosted sandbox. Nothing changes for the application, which goes on using the API key, AWS credentials, or Google Cloud credentials it already had. On Claude Models on Google Cloud (Anthropic managed) and Claude Platform on AWS, the worker presents the platform's credentials. Outside that exception, the worker needs something new that you generate in the Claude Console: the environment key.